**Checking which custom tools supply URLs to web_fetch**

To learn whose custom tool results can supply fetchable URLs to a Managed Agents agent's web_fetch tool, read the agent through the public beta Anthropic Terraform provider's `anthropic_beta_agent` data source. A null value does not mean that custom tools are shut out: null means the setting was not set, which allows every custom tool's results. The value is found in `client_tool_results`, nested in `web_fetch.url_sources` under `tools.agent_toolset_20260401.configs`.

```
tools.agent_toolset_20260401.configs.web_fetch.url_sources.client_tool_results
```